**Q: I assume going over the page limit is what sinks most completed proposals on the paperwork side?**

The go/no-go reference in the grant-rfp-writer skill, part of Anthropic's Small Business plugin, points to something else: portal registration. Page limits do appear on its list of compliance mechanics, the logistical items that decide whether a deadline is reachable, under format constraints. But the reference says portal registration kills more finished proposals than anything else on that list.

The cause is lead time. SAM.gov and several agency systems take days to weeks to register with, so a proposal can be fully written while the organization still lacks an active registration.